A learner with no dataset, notes, or document to attach can still get a hands-on tool for understanding a formula. All that is required is a message describing what they want to handle and observe. From that prompt alone, Claude on Claude.ai builds an interactive canvas in the conversation, for example an empty scatter for exploring linear regression. Nothing has to be uploaded, because the language of the request supplies the context.